# Code review: descriptions and instructions for an MCP server used in Claude Code

The change under review adds a tool to a ticket-tracker Model Context Protocol (MCP) server. Claude Code's tool search defers tool definitions until Claude needs them, but this `tools/list` entry asks to load upfront:

```json
{
  "name": "search_tickets",
  "description": "Searches the ticket tracker by keyword",
  "_meta": {
    "anthropic/alwaysLoad": true
  }
}
```

**Comment 1: the flag selects the shorter limit.** By default, Claude Code cuts the description of an upfront-loaded tool at 4,096 characters, while a tool loaded through tool search gets 16,384. Claude sees only the text before the cut. This one-line description is safe, but if it grows, 4,096 is its budget.

**Comment 2: unmarked tools can face that limit too.** A tool loads upfront and keeps the shorter limit whenever it isn't deferred. Being marked to load upfront is one case; tool search being off and the server being exempt from deferral are others. Put critical details at the start of every description.

**Comment 3: lead with searchable words.** When tool search compares Claude's query with a description, it reads only the part inside the shorter limit. "Ticket" and "keyword" appear in the first line here. Do the same for the deferred tools, even those with long descriptions.

**Comment 4: the server instructions field is empty.** Please fill it in, since it helps Claude judge when to search for these tools. Say what category of tasks they handle, when Claude should search for them, and what the server's key capabilities are. Instructions are also cut at 4,096 characters by default, so keep them concise.